**Some Claude Compliance API 404s mention a chat or file and others only say `Not found`. Is the wording cosmetic?**

The wording points to different causes. A message naming a resource or resource type says that the ID in the path does not exist or was already deleted, with some exceptions for sessions and for the new projects experience. A bare `Not found` says that the request did not authenticate or that the path does not exist. It can come from any endpoint, list endpoints included, so check the path and the key in your `x-api-key` header before discarding IDs.

The Security posture endpoint, `GET /v1/compliance/organizations/{organization_id}/security_posture`, is an exception. There, a bare `Not found` does not mean that authentication failed.